A billing problem can be written into Go error handling for the Claude API as the number 402 or as the name `"billing_error"`. Either check starts the same way, with `errors.As` producing an `*anthropic.Error`. From there, a developer who prefers numbers compares the `StatusCode` field, and one who prefers names calls the `.Type()` method.

```go
if errors.As(err, &apierr) {
    if apierr.StatusCode == 402 {
        // by status
    }
    if apierr.Type() == "billing_error" {
        // by type name
    }
}
```